**The final check in `/eval-builder`**

`/eval-builder`, the public beta Claude Code command that tests `/code-review` on past pull requests, sets part of the test set aside once the set is large enough. The threshold is 20 pull requests that introduced a bug. From then on, the eval reserves about a third of the set as a final check and reports only total scores for that portion. Those totals show whether a rule you added to `REVIEW.md` also works on bugs that you didn't have in mind when writing it.